A developer deciding whether a beta header is needed to use tools with Claude can leave it out. The feature, called tool use, needs no such header because it has been out of beta since May 30, 2024. That status holds on the Claude API, on Amazon Bedrock, and on Vertex AI.